**Q: Claude Science is set up in our HIPAA organization, and researchers want the plugins to query UniProt. What needs enabling, and what's the catch?**

An Owner goes to **Organization settings > Capabilities**, turns on the **Allow network egress** and **Allow plugin-listed web requests** toggles, and accepts the notices. That lets plugins look things up on research sites such as UniProt.

There are two consequences to weigh. Claude can then send data to those sites. Also, neither setting is limited to Claude Science: both apply outside it as well. Claude Science is in beta and isn't covered under your Business Associate Agreement (BAA), so protected health information must be kept out of it.